**I have a Python list of article headlines and want Claude to handle them all in one asynchronous job. How do I submit that with the SDK?**

Call `client.messages.batches.create()` in the Anthropic Python SDK and pass it a `requests` list. Wrap each item in `Request`, imported from `anthropic.types.messages.batch_create_params`, and give it a unique `custom_id`. Its `params` is a `MessageCreateParamsNonStreaming`, imported from `anthropic.types.message_create_params`, which holds the usual Messages API parameters.

```python
import anthropic
from anthropic.types.message_create_params import MessageCreateParamsNonStreaming
from anthropic.types.messages.batch_create_params import Request

client = anthropic.Anthropic()

headlines = ["City opens new bike lanes", "Library extends weekend hours"]

message_batch = client.messages.batches.create(
    requests=[
        Request(
            custom_id=f"headline-{i}",
            params=MessageCreateParamsNonStreaming(
                model="claude-opus-5-6",
                max_tokens=1024,
                messages=[
                    {"role": "user", "content": f"Pick a category for: {text}"}
                ],
            ),
        )
        for i, text in enumerate(headlines)
    ]
)

print(message_batch)
```

The call creates one Message Batch with two requests, which the Message Batches API then processes asynchronously.